**Opus 5.5 and Sonnet 4.5 as defaults under EU and Asia Pacific prefixes on Amazon Bedrock**

Claude Code users with an EU or Asia Pacific prefix on the Amazon Bedrock Invoke API can find Opus 5.5 and Sonnet 4.5 as their defaults in place of Opus 5.6 and Sonnet 5.6. Each older model holds its place until a regional prefix in the account lists its 5.6 counterpart. The message that signals a session running on an older version reads `<model> would run outside your AWS region`.